A veterinary clinic chain uses Claude Managed Agents to draft medication refill notes, and a receptionist gets a text whenever the agent stops to wait for approval. To stop repeat texts, the developer remembered every session ID already seen. Now only the first pause in a session reaches anyone.

The value to remember is the top-level `id` of the webhook payload, a string starting with `whe_`. It names the event and not the delivery, so every retry of one event repeats it unchanged. With the Python SDK inside a Flask route:

```python
event = client.beta.webhooks.unwrap(
    request.get_data(as_text=True),
    headers=dict(request.headers),
)
if event.id in seen_event_ids:
    return "", 204
seen_event_ids.add(event.id)
```

`unwrap()` verifies the signature using the secret in `ANTHROPIC_WEBHOOK_SIGNING_KEY` and needs the raw request body. A repeated event still gets a 2xx response, which acknowledges the delivery without sending a second text.